Before a launch, Grace, who coordinates tooling for a sales organization, needs a list of exactly which plugins in a zipped collection would fail to arrive in claude.ai, so that she can message each author.

Validate Plugin Marketplace Archive (`POST /v1/organizations/plugin_marketplaces/validate_archive`) provides it in the report's `plugin_errors` array, which has one entry for every plugin that a synchronization would skip entirely. An entry has this shape:

```json
{
  "error": "error",
  "error_code": "marketplace_sync_plugin_missing_manifest",
  "name": "name"
}
```

`name` is the plugin's name as its entry in `marketplace.json` declares it, and `error` explains why it would be skipped. `error_code` is the stable identifier, so any script logic should branch on it and not on the wording of `error`.

The endpoint is in the Plugins API, which only Claude Enterprise organizations can use; Claude Platform (Claude Console) organizations and organizations with HIPAA readiness enabled cannot.